`/litigation-legal:matter-workspace new <slug>` is the subcommand that creates a matter workspace in the litigation-legal plugin, part of Anthropic's claude-for-legal GitHub repository. A slug is the short lowercase, hyphenated name of a matter, such as `acme-msa-2026`. As its first step, the `matter-workspace` skill tells Claude to confirm that the slug is not already present in `matters/<slug>/` or in `matters/_archived/<slug>/`. If the slug turns out to be reused, Claude is to ask the user to pick a different one.